**Questions from a team moving to Claude Sonnet 5.5: preserved thinking**

Claude Sonnet 5.5 has preserved thinking, meaning that the Claude API checks each replayed `thinking` block against the system prompt, tools and messages that came before it.

*Does every multi-turn application have work to do?*
No. One question settles it: between two requests of a conversation, does the harness alter earlier turns, the system prompt or the tool list? If none of them changes, the migration ends there. It also ends there when Claude Code, claude.ai or Claude Managed Agents manages the history, or when the Claude Agent SDK does and the system prompt given to it stays the same.

*We searched our code and found no line that rewrites a message. Is that enough?*
Not by itself, because indirect changes count too. The bytes served at a URL may differ later, an MCP tool list that is not pinned may shift, and a proxy may modify the request. Any of these changes the compared content with no explicit edit in the harness.

*We do change the prefix. What comes first?*
Three things get established before any fix: the scope, a quality bar and a baseline. The request and the repository answer what they can, and the people who own the application answer the rest. Only they can say which edits are deliberate.

*Could we skip all this and let the API drop blocks that don't match?*
That option exists as `drop_block`, and it must be chosen explicitly. It loses the affected reasoning silently instead of failing the request. The migration guide for Claude Fable 5.2 calls it a stopgap, and the edits behind the mismatches still need to be found.